**A sales plugin for Cowork, as Anthropic illustrates it**

A sales plugin is the example Anthropic uses to show what Cowork plugins (bundles of skills, connectors, slash commands, and sub-agents) can do. Such a plugin could connect Claude to a company's CRM and knowledge base, teach it the company's sales process, and supply commands for everything from prospect research to call follow-ups. The user defines the plugin's contents once. After that, Claude pulls from that context whenever it is relevant.